**Trigger phrases of command-development and agent-development**

The command-development and agent-development skills in Anthropic's plugin-dev toolkit for Claude Code plugins each have their own trigger phrases, the wordings that load a skill. command-development responds to phrases such as "create a slash command", "add a command", "command frontmatter", "define command arguments" and "organize commands". agent-development responds to phrases such as "create an agent", "add an agent", "write a subagent", "agent frontmatter" and "autonomous agent".